After setup, an operations director looks at the list of things still missing and asks what actually happens if the plant leaves them blank. The answer in Claude for Manufacturing is the degradation map, a table in the onboarding skill's config profile. Each row names a config item, the skills that read it, and what the consuming skill does when the item is missing. That behavior is always "state the limit," never "guess."

Onboarding's step 11 gaps list is generated from this table, so each gap the director sees corresponds to a row describing its consequence. All twelve of the plugin's skills are built against the table as a contract. The profile captures every value listed in it, regardless of which skill happens to read that value in a given run.